# Style rules for finding-stage prompts on Claude Sonnet 5

A finding-stage prompt is the instruction that makes a model read code and list suspected bugs. These rules apply when the model is Claude Sonnet 5 and the aim is coverage, meaning that as few real bugs as possible go unreported.

**Rule 1: Ask for everything, and name the hard cases.** Anthropic's recommended prompt starts with "Report every issue you find, including ones you are uncertain about or consider low-severity. Do not filter for importance or confidence at this stage - a separate verification step will do that."

**Rule 2: Say which mistake is worse.** The same prompt tells Claude Sonnet 5 that its goal is coverage and that "it is better to surface a finding that later gets filtered out than to silently drop a real bug."

**Rule 3: Turn doubt into labels.** Uncertainty should travel with a finding and not remove it. The prompt closes with this request:

```text
For each finding, include your confidence level and an estimated severity so a downstream filter can rank them.
```

**Rule 4: Describe the pipeline.** Where the harness verifies, deduplicates or ranks findings in a separate stage, state explicitly that the model's job while finding is coverage rather than filtering. Claude Sonnet 5 reviews often benefit when confidence filtering is moved out of the finding step. A harness without an actual second step can still use the recommended prompt.

**Rule 5: Measure each revision.** Run prompt changes against a subset of your evals or test cases and iterate. The gains to confirm are in recall, the fraction of real bugs reported, or in F1 score, which combines recall with precision.